Suppose a Python chat service running Claude Opus 5.6 should have its history summarized at 150,000 input tokens, with that number written in the request. The request below does so through the Claude Messages API's threshold compaction beta: it names the beta, allows 16,000 output tokens (the limit also caps the summary, and 16,000 is the advised minimum on Claude Opus 5.6), and nests a `trigger` inside the `compact_20260112` edit.

```python
client = anthropic.Anthropic()
messages = [{"role": "user", "content": "Let's plan my novel"}]
edit = {
    "type": "compact_20260112",
    "trigger": {"type": "input_tokens", "value": 150000},
}
response = client.beta.messages.create(
    betas=["compact-2026-01-12"],
    model="claude-opus-5-6",
    max_tokens=16000,
    messages=messages,
    context_management={"edits": [edit]},
)
```